**Q: The agent in my research session keeps pulling pages from a site I don't want cited. Can I filter that domain without starting over, and will the filter stick?**

You can filter it in the same session. A Claude Managed Agents (beta) session update to `agent.tools` can change permission policies and per-tool web settings, and domain filters are one of those settings. Once you update `blocked_domains` or `allowed_domains`, the new values apply for the rest of that session.

They stick only there. Session updates are local and aren't written to the underlying agent. Send the update while the session is `idle` with no open workflow run, and include every tool you want to keep, because the `tools` array you send replaces the old one entirely.